The request had gone through and Claude's `xlsx` skill had made a budget workbook. Now a junior developer at an events company needed the actual spreadsheet on disk for the finance lead, and she was looking at a response object full of blocks.

The Excel example in the Claude Skills Cookbook handles this in three moves. It walks through `response.content` until it finds a `tool_result` block whose output mentions a `file_id`, the identifier of the created file. It passes that ID to the Files API with `client.files.download`. Then it writes the downloaded content to a local file opened in `"wb"` mode:

```python
file_id = None
for block in response.content:
    if block.type == "tool_result" and hasattr(block, 'output'):
        if 'file_id' in str(block.output):
            file_id = extract_file_id(block.output)  # Parse the file_id
            break

if file_id:
    file_content = client.files.download(file_id=file_id)
    with open("outputs/budget.xlsx", "wb") as f:
        f.write(file_content.read())
```

The snippet calls `extract_file_id` to parse the ID but does not define it.